**When to stay on GKE 1.35 and hold upgrades**

Google Kubernetes Engine (GKE) offers no way to return a cluster to an earlier minor version once it has moved forward. That one-way behavior affects anyone deploying self-hosted Claude Managed Agents with its Helm charts at one particular version. Remaining on GKE 1.35, with automatic upgrades on hold, is the required setup when the release being installed is 0.16.0.